Four kinds of error must never produce a 500 in the sample shop service from Anthropic's claude-cookbooks repository, because each has a status code of its own. Missing stock gets 409, an unknown id gets 404, a forbidden action gets 403 and bad input gets 400. This mapping is the API rule in the `RULES.md` file of tinyshop.